Anthropic's example Claude Code plugins, mentioned in its October 9, 2025 announcement, cover PR reviews, security guidance, and Claude Agent SDK development. The set also includes a meta-plugin, which is a plugin for creating new plugins. A Claude Code plugin is a collection of slash commands, agents, MCP (Model Context Protocol) servers, and hooks that installs with a single command.